**Pasting a tunnel credential without echo or an empty file**

An engineer deploying a Claude Enterprise MCP tunnel with Docker Compose can paste the connect token at a prompt that displays nothing and writes nothing if the input is blank. `read -rs` keeps the prompt silent, and the `[ -n "$TOKEN" ]` test guards the write:

```bash
(
  sudo -v && printf 'Connect token: ' && read -rs TOKEN; echo
  [ -n "$TOKEN" ] && printf %s "$TOKEN" |
    sudo install -m 0400 -o 65532 -g 65532 /dev/stdin data/connect-token &&
    sudo ls -l data/connect-token
)
```

Success looks like an `ls -l` line with a nonzero size and the present time. The resulting file, mode `0400` with `65532` as owner and group, is `data/connect-token` in the deployment directory.